Marta administers her company's Claude Platform organization and writes internal tooling in PHP. She had been assembling raw HTTP requests for organization management because her installed SDK, version 0.43.0, had no methods for it.

Upgrading removes the workaround. The Anthropic PHP SDK added the Admin API organization resources in version 0.44.0, dated 2026-08-26, and placed them under `client.beta.organization`. As the path shows, they arrived in the beta namespace. Version 0.53.0 (2026-09-30) later reported that the Organization API endpoints had become generally available.

Version 0.44.0 carried other additions that Marta's colleagues might need: the `thinking-display-updates` beta, and the `SessionThreadAgentEntry` type, which represents a session thread's agent. It also filled in missing public beta values in the `AnthropicBeta` enum, the SDK's list of beta names.